Ravi is the only engineer at a small publishing company, and two chores slow him down. His coding backlog keeps growing, and each morning someone clicks through the same screens in a desktop program by hand. He wants to learn what Anthropic offers for each problem.

The "Agents" module of the Claude Academy course "Claude with Amazon Bedrock" shows two Anthropic tools in action across 7 lessons. Claude Code accelerates development workflows, which speaks to his backlog. Computer Use automates UI (user interface) interactions, which speaks to the repeated clicking. The module also includes integration patterns for MCP, the Model Context Protocol. "Agents" is the last module listed, after the 12-lesson MCP module, in a course that runs from basic requests through advanced agent implementations.